**Researching a company or a person for sales**

When a seller needs intel they can act on about a particular company, or about a particular individual, Claude Cowork has a skill for the job. The subject of the research can be either an organization or a person. The skill to run is /account-research, and it comes with the Sales plugin, the same plugin that provides /call-prep.